# Runbook: renewing the egress gateway certificate for self-hosted Claude Managed Agents on Kubernetes

The egress gateway (`cma-egress`), the proxy between sandboxes and the internet, uses a certificate authority whose certificate is valid for 825 days. Renew it at a time when no session runs, using OpenSSL 3.0 or later.

Renewal repeats the whole creation step and makes a new certificate authority and a new gateway key, so the `egress-ca.key` file deleted at install time isn't required. The one change is that each of the four `kubectl create` lines ends in `--dry-run=client -o yaml | kubectl apply -f -`:

```bash
(umask 077 && openssl req -x509 -newkey ec -pkeyopt ec_paramgen_curve:P-384 -pkeyopt ec_param_enc:named_curve -nodes -days 825 \
  -subj "/CN=cma-server egress gateway" \
  -addext "basicConstraints=critical,CA:TRUE,pathlen:0" \
  -addext "keyUsage=critical,keyCertSign,cRLSign" \
  -addext "subjectKeyIdentifier=hash" \
  -keyout egress-ca.key -out egress-ca.crt)
kubectl -n cma create secret tls cma-egress-ca --cert=egress-ca.crt --key=egress-ca.key --dry-run=client -o yaml | kubectl apply -f -
kubectl -n cma-server create configmap cma-egress-ca --from-file=ca.crt=egress-ca.crt --dry-run=client -o yaml | kubectl apply -f -
GATEWAY_KEY=$(openssl rand -hex 32)
printf %s "$GATEWAY_KEY" | kubectl -n cma create secret generic cma-egress-gateway-key --from-file=gateway-key=/dev/stdin --dry-run=client -o yaml | kubectl apply -f -
printf %s "$GATEWAY_KEY" | kubectl -n cma-server create secret generic cma-egress-gateway-key --from-file=gateway-key=/dev/stdin --dry-run=client -o yaml | kubectl apply -f -
unset GATEWAY_KEY
```

Delete the new `egress-ca.key`, because its holder can impersonate any website to your sandboxes. Then restart the servers and the gateway:

```bash
kubectl -n cma-server rollout restart deployment -l anthropic.com/role=server
kubectl -n cma rollout restart deployment/cma-egress
```

To confirm that the gateway works, use an environment variable credential, such as a `GITHUB_TOKEN` that lists `api.github.com`. Start a session with its vault and have the agent run `printenv GITHUB_TOKEN`, which should show a placeholder starting with `cma_ph_`. Next, have it run `curl -sS -H "Authorization: Bearer $GITHUB_TOKEN" https://api.github.com/user`. A working gateway swaps in the token, and GitHub returns that account's profile.